**Troubleshooting: a Claude Code background session fails to start**

These entries cover background sessions in Claude Code's agent view, the research-preview screen opened with `claude agents`. The supervisor is the background service that starts and restarts session processes.

*The session exits immediately with `--agent '<name>' not found`.* The name given to `claude --bg` with `--agent` matches none of your subagents. Claude Code v2.1.191 turned this into a failed launch, where older versions fell back to the default agent. Correct the name. `claude agents` gained its own `--agent` flag in v2.1.157, the release in which dispatched sessions began honoring the `agent` setting.

*`claude --bg` is rejected with an error.* Check for `-p` or `--print` on the same command. Version 2.1.198 started refusing that combination, so remove the print flag.

*The row says `possibly low memory — free some up and retry`.* The session's process exited before startup finished on a host with little memory. This hint was added in v2.1.199; earlier rows gave only the bare exit reason. Free memory and try again.

*`Could not resolve authentication method` appears for no clear reason.* Version 2.1.174 fixed spurious cases of this error. In that release the supervisor began handing pre-warmed workers a fresh credential snapshot, and background sessions stopped inheriting gateway endpoint variables such as `ANTHROPIC_BASE_URL` from the shell that launched the supervisor. If you need to sign in, v2.1.198 made `/login` run in agent view and open the sign-in dialog.

*The supervisor won't accept connections.* From v2.1.195, a supervisor in that state exited and released its lock without help.